**`syncClaudeAiPlugins`**

Setting `syncClaudeAiPlugins` to `false` stops Claude Code terminal sessions from downloading and loading the plugins synced from claude.ai for each user's account. It requires Claude Code v2.1.273 or later. Administrators set it in managed settings, and each user can also set it in their own user or local settings.

```json
{ "syncClaudeAiPlugins": false }
```

It can't turn off one synced plugin alone. For that, put `"<name>@synced": false` in `enabledPlugins`.